**How to restore logs and health checks in the long-horizon coding agent demo**

The GitHub repository anthropics/riv2025-long-horizon-coding-agent-demo, built for the AWS re:Invent 2025 demo and now archived, holds an agent that builds applications from GitHub issues on AWS Bedrock AgentCore. Its LEARNINGS.md records two monitoring faults and their fixes.

**Step 1: Correct the log group name.** The Makefile told the OTEL exporter, which sends container logs to CloudWatch, to use `/aws/bedrock-agentcore/runtimes/<RUNTIME_ID>`. AgentCore actually creates `/aws/bedrock-agentcore/runtimes/<RUNTIME_ID>-DEFAULT`. The ADOT sidecar routes logs by the `x-aws-log-group` header, so CloudWatch received no container logs, even after the IAM permissions were fixed. Add the suffix to both variables:

```makefile
OTEL_RESOURCE_ATTRIBUTES = \
  service.name=$(AGENT_NAME),\
  aws.log.group.names=/aws/bedrock-agentcore/runtimes/$(AGENT_RUNTIME_ID)-DEFAULT

OTEL_EXPORTER_OTLP_LOGS_HEADERS = \
  x-aws-log-group=/aws/bedrock-agentcore/runtimes/$(AGENT_RUNTIME_ID)-DEFAULT,\
  x-aws-log-stream=runtime-logs,\
  x-aws-metric-namespace=bedrock-agentcore
```

**Step 2: Apply the change** with `make update-runtime-env`.

**Step 3: Make the health check assume a role.** The `check-session-health` job in `issue-poller.yml` ran on direct IAM user credentials with no `role-to-assume`. That user held only `sts:AssumeRole` and `sts:TagSession`, and the job failed with `AccessDenied: User ... is not authorized to perform: cloudwatch:GetMetricStatistics`. All the other workflow jobs already assumed a role. Change the job's credentials step to this, where `<REGION>` is the target AWS region:

```yaml
- name: Configure AWS credentials
  uses: aws-actions/configure-aws-credentials@v4
  with:
    aws-access-key-id: ${{ secrets.AWS_ACCESS_KEY_ID }}
    aws-secret-access-key: ${{ secrets.AWS_SECRET_ACCESS_KEY }}
    aws-region: <REGION>
    role-to-assume: ${{ secrets.AWS_AGENTCORE_ROLE_ARN }}
    role-duration-seconds: 900
```

**Step 4: Check the assumed role.** It must have both `cloudwatch:GetMetricStatistics` and `ssm:GetParameter`.